A developer who wants to delegate a bug fix, a test or a multi-day migration, while keeping control over what the tool is allowed to do, is the user Anthropic addresses with Claude Code. Permissions in this coding product are set by the person who hands over the task. That person also directs and reviews the work, and can do so from Slack, the web, an IDE, the terminal or the desktop.